**"The scenario" in the agent-sdk-workshop README template**

"The scenario" is the first heading after the title and description in the agent README template of anthropics/agent-sdk-workshop. Under it, the author describes what the agent's mock data contains and what situation the agent is handling. The template supplies two questions to answer there: what a human doing this job has open on their screen, and what decision that person is trying to make.